**First time running this. What files does the Compose setup step produce, and how do I tell that it finished cleanly?**

The setup component of a Claude Enterprise MCP tunnel on Docker Compose writes two things to `data/` in the deployment directory: its certificate authority (CA) and the proxy's server certificate. If it finds a CA in `data/` already, it keeps that CA, so a rerun to correct a tunnel domain or ID leaves the existing one in place.

To confirm success, read the end of the log. A successful run finishes with:

```
init completed successfully
```

In a domain or ID correction, the next step is to apply the change on the first host. For research preview tunnels, the correction steps apply only on release 3.0.0 or later.